**Is there a verbose flag or header that makes Anthropic's token exchange say which check my JWT failed?**

The response won't tell you, and that is intentional. Workload Identity Federation answers every denied assertion (the JWT your identity provider issued) in the same way: status `401`, error `authentication_error`, message `Authentication failed`. An expired token, a wrong issuer and a claim mismatch all look identical to the caller. Anthropic keeps them identical because an error that varied by failed check would let a caller probe how a federation rule is configured, one request at a time. The detail you want is available elsewhere: the authentication history in the Claude Console records the deny reason on the attempt's entry.